"Introduction to Claude Cowork," a Claude Academy course, asks for no coding experience and no command-line experience. The only skill it expects is comfort with everyday desktop apps. Its other prerequisites concern access: a paid Claude plan (Pro, Max, Team, or Enterprise), and the Claude desktop app for lessons that work on folders on the learner's computer.